Data security guidance in the clinical-trial-protocol skill of Anthropic's `anthropics/life-sciences` repository covers electronic systems and physical records. Data sits on secure, password-protected servers and is encrypted during storage and transmission. Access is role-based, with unique user IDs. Audit trails are 21 CFR Part 11 compliant and log all entries, modifications and deletions with user ID and timestamp. Backups are automated and accompanied by a disaster recovery plan. Physical records are kept in locked storage with restricted access.